**We route MCP traffic through a reverse proxy and a load balancer. I take it session affinity is the Enterprise IG's main gateway concern?**

That view is out of date. The Model Context Protocol (MCP) moved to a stateless protocol core in the 2026-07-28 release, and the Enterprise Interest Group's gateway focus shifts accordingly, away from session affinity and toward gaps that persist in a stateless model. Those gaps are header and context propagation, authorization handoff across proxies, and policy enforcement at the gateway. Setups like yours are in scope: the group documents enterprise deployment patterns in which MCP traffic passes through API gateways, load balancers, reverse proxies and security proxies.